One clear system prompt, 4-5 thin data tools and firm output guardrails would often cover most of a use case for which teams propose far more machinery. The heavier proposals stack an intent classifier, a fixed multi-step reasoning pipeline, user-segment buckets and separate recommendation branches under a multi-agent orchestrator, and much of that structure does work the model no longer needs done for it. Anthropic describes this common feedback in "Building agents: When to fold subagents into your main agent loop," dated October 22, 2026.